**Code review: vulnerability agent built on the Claude Agent SDK (Python)**

The change adapts the Claude Cookbook's vulnerability detection agent (tutorial published April 22, 2026) and is set to run directly on a developer's laptop.

```python
find_options = ClaudeAgentOptions(
    model="claude-opus-4-7",
    cwd="/home/dev/checkout",
    allowed_tools=["Read", "Grep", "Glob", "Bash"],
)
...
report = json.loads(raw)   # raw: text from the report query()
post_to_tracker(report)    # our own helper
```

**Comment 1, blocking: `"Bash"` outside a sandbox.** Granting the shell tool has a good purpose. It lets the agent build the target with `-fsanitize=address` and confirm that a suspected memory bug crashes. The tutorial pairs that permission with a condition, though: the agent runs inside a sandboxed container. Either move this into a container or drop `"Bash"` and keep the file tools `Read`, `Grep` and `Glob`.

**Comment 2, blocking: unvalidated report.** `json.loads` shows only that the text parses. It says nothing about a missing required key or a `severity` outside `critical`, `high`, `medium` and `low`. Validate the findings with `jsonschema` first and retry on failure. After that, map them to SARIF or to our ticket schema, and make the POST the final step. The current code skips both validation and mapping.

**Comment 3, question: do we want to own the container?** If nobody on the team wants to maintain sandboxing and scaling, Claude Code Security removes that work. We would aim it at the repository, and Anthropic would take care of both.

**Comment 4: authorization.** Please confirm in the description that we are authorized to assess this checkout. That is required for any real target.